The `data` array in a Compliance API List chats response (Claude Enterprise) holds one metadata object per chat and no message content. Alongside it sit the pagination fields `has_more`, `first_id` and `last_id`. An entry in `data` looks like this:

```json
{
  "id": "claude_chat_01H5CWunD7RpVJ5bHa8RCkja",
  "name": "Product Requirements Discussion",
  "created_at": "2026-04-10T08:09:10Z",
  "updated_at": "2026-04-10T09:10:11Z",
  "deleted_at": null,
  "href": "https://claude.ai/chat/abcdef01-2345-6789-abcd-ef0123456789",
  "model": "claude-opus-5-6",
  "organization_uuid": "91012d09-e48b-438e-a489-1bebfd8fa6f9",
  "project_id": null,
  "user": {
    "id": "user_01WxYzAbCdEfGhJkMnPqRsTu",
    "email_address": "user@example.com"
  },
  "tags": {
    "cost_code": "CC-4410"
  }
}
```

Its `user` object identifies a person by `id` and `email_address`.